The Compliance API is the one to standardize on when software needs to consume Claude organization events on a continuing basis. Its Activity Feed, `GET /v1/compliance/activities`, is open to any key that carries the `read:compliance_activities` scope. The alternative in claude.ai, the audit log export, is significantly narrower: owners and primary owners get a CSV download with a capped lookback window and no chat, file, or project content.